Sentry MCP carries a value statement in the reference file of the claude-automation-recommender skill (claude-code-setup plugin, anthropics/claude-plugins-official): "Claude can investigate Sentry issues, find root causes, and suggest fixes." The statement names three steps: looking into an issue recorded in Sentry, tracing it to its cause, and proposing a fix. It is the skill's own account of what this Model Context Protocol (MCP) server adds, and it accompanies the server's listing as best for error tracking and debugging.